Omar's Rust onboarding script skips any Anthropic API error saying that someone is already a member. It recognized that case through the `AlreadyMemberErrorDetails` type, which has vanished after an upgrade.

This was a breaking change in version 0.2.0 of the Anthropic SDK for Rust, released on 2026-12-16. The SDK began keeping details only for the error codes that have any. `ErrorDetails` lost its variants for error codes that come without data, and the types of those variants, such as `AlreadyMemberErrorDetails`, were removed. For such a code, `details()` returns `ErrorDetails::Unknown`, which cannot tell Omar which error he got.

He should match on `error_code()` instead. It still returns a variant of `ErrorCode` for each of these codes, and the one that his script needs is `ErrorCode::AlreadyMember`.